**I'm new to administering Claude Desktop on 3P. When someone logs in through our identity provider, where does that login actually happen, and do I get a say in it?**

You do, through the `inferenceIdpAuthFlow` key, labeled "Identity provider sign-in flow" in the app. It is an enum available since version 2.7032.0, with two values. `browser` runs the sign-in in the system browser and is the default. `broker` runs it through the operating system's Microsoft Entra broker, which needs Microsoft Entra ID and does not work on Linux.

For `browser`, register this redirect URI with your identity provider:

```
http://127.0.0.1:<port>/callback
```

On Entra, register it without a port:

```
http://127.0.0.1/callback
```